# How to turn off artifact apps in Claude Desktop with device policy (MDM)

Users on Claude Team and Enterprise plans can install artifacts as apps, a beta feature. Device policy, delivered through mobile device management (MDM), lets an admin switch parts of this off on a computer. The keys can only turn features off.

1. **Update Claude Desktop first.** The keys need version 6.6395.1 or later on macOS and 6.6395.0 or later on Windows. Order matters, because an older Windows version that doesn't recognize the keys can turn off computer use.

2. **Choose what to block.** There are three keys. One turns off installed apps, one turns off app permissions along with full access, and one turns off full access alone. App permissions cover notifications, keyboard shortcuts, a menu bar or system tray item, and floating windows. Full access covers running programs and reading, changing, or deleting files without asking each time.

3. **Put the key in the right place.** On macOS, set it to false in a computer-level profile under this domain:

```
com.anthropic.claudefordesktop
```

If a user-level profile sets the same key, the computer-level value applies. On Windows, set it to DWORD 0 here:

```
HKLM\SOFTWARE\Policies\Claude
```

Keep every Claude key in `HKLM`, since Claude ignores values under `HKCU` once `HKLM` holds a Claude value.

4. **Allow for the side effects.** Setting any of these keys marks the computer as managed. Among other changes, the Release channel setting is hidden, and some features, such as WSL sessions, are turned off unless you allow them.

5. **Wait, then check.** Turning a key off takes up to about five minutes. To turn a feature back on later, Claude Desktop has to be restarted.